**These Idira SWA tokens expire quickly anyway, so is an online JWT decoder fine for a quick look while I debug Claude API federation?**

No. A JWT-SVID from Idira Secure Workload Access (SWA) is short-lived, but it is still a live credential: it's what your workload exchanges for an Anthropic access token through Workload Identity Federation. Keep it out of web-based decoders.

Decode it where the workload runs. On Kubernetes, use `kubectl exec` to get into your application container. On a VM or bare-metal host, run the decoding command as your workload's user. The values to inspect are `iss`, `sub`, `aud` and the lifetime, which is `exp` minus `iat`. A test call also lets you read the claims on the Claude Console's **Authentication events** tab.